**An empty Claude Code settings file in VS Code**

An empty settings file may be empty only because a different program has not finished writing to it, so the first response in VS Code is to wait a minute and retry. Writing `{}` into the file is the second step, used when the same message comes back. Claude Code reports the condition, with the file's location in place of `<path>`, as `Settings file is empty, and another program may still be writing it: <path>`.